The first board meeting with operating metrics is scheduled for the stretch from day 61 to day 100 after an acquisition closes. That period also brings the earliest results from quick-win initiatives, a report on how every value creation lever is progressing, and changes to the plan drawn from what has been learned early on. Anthropic's value-creation-plan skill, in the anthropics/financial-services repository, titles this last part of its 100-day plan "Execute & Measure".